With no budget for materials, a librarian in regional Queensland has been stitching together online safety handouts from assorted blog posts. His patrons range widely in age and background, and some have started asking him about AI tools such as Claude.

A better starting point for the safety material is the eSafety Commissioner, the Australian Government's independent online safety regulator. It produces information and advice that is free, evidence based and easy to use, written for general and diverse audiences. It also empowers individuals and communities through training and education. Free material suits the librarian's budget, and content meant for diverse audiences suits his patrons. The Claude Help Center article "Report a Concern: Australian DIS Standard compliance" lists these functions and links to the eSafety Commissioner's website for further information.